Multi-turn prompt caching in the Claude API places a `cache_control` breakpoint on the last content block of the most recently appended turn. In pseudocode, for the last user turn:

```json
// Last content block of the last user turn
messages[-1].content[-1].cache_control = {"type": "ephemeral"}
```

With the marker there, each subsequent request reuses the entire prior conversation prefix, meaning the conversation up to that marked block.